**Showing what Claude Sonnet 5.6 is working on**

An interface that needs to display progress can have Claude Sonnet 5.6 stream brief descriptions of its current work. The Claude API setting for this is `display: "titles"`, and the short descriptions are called thinking titles. Choosing them means giving up the thinking summary, because the titles replace it. Thinking titles aren't exclusive to Claude Sonnet 5.6: they are a beta feature for Claude 4 and later models.